**Q: The authentication hole that Claude Mythos Preview caught at Comcast was presumably one badly written module that reviewers overlooked, yes?**

It wasn't. According to Anthropic's account of October 6, 2026, no single defective component caused the vulnerability in Comcast's public-facing platform. It arose from the interaction of multiple systems and assumptions, which appeared correct when they were reviewed independently. Claude Mythos Preview identified it by reasoning across the software ecosystem and maintaining context across code, configuration and application behavior, rather than evaluating individual files or components in isolation. Because the gap emerged across several interacting components, it was difficult to detect through conventional approaches.